An IT administrator at a logistics firm already issues each back-office service an ID and a password-like string. A team now wants one of these services to call a Model Context Protocol (MCP) server unattended, and she fears she will have to replace her whole setup first.

The MCP proposal SEP-1046, created on 2025-07-23, made room for this arrangement. In its OAuth client credentials flow, meant for machine-to-machine scenarios, client secrets sent via HTTP Basic authentication were allowed for maximum compatibility with existing systems. Under that design her service can send its client secret through HTTP Basic authentication. She should know that this is the allowed option and not the preferred one: JWT Assertions as per RFC 7523 were the RECOMMENDED choice. SEP-1046 is a Final, historical record, so the current MCP specification decides the binding requirements.